A ski resort's concierge bot decides whether Claude has finished by guessing from the wording of the reply. The guess is fragile, and the developer wants a dependable signal for when to go around again and when to show the guest an answer.

The `stop_reason` field of a Claude Messages API response is that signal, and it drives the tool loop, the cycle in which Claude calls a tool and the code returns the result. A value of `tool_use` calls for another request: the bot runs the tool, then sends the conversation back with the response's content and the result added. A value of `end_turn` ends the loop.

In a single weather lookup, the first response stops with `"stop_reason": "tool_use"` and the second with `"stop_reason": "end_turn"`. Other stop reasons exist too, so the concierge code shouldn't assume that these two values are the only ones it can receive.